Seeing, modifying, and freely sharing the code are all open to someone who builds an AI app in the Claude app. What they work with, in Anthropic's words from July 25, 2025, is "real code that orchestrates complex AI functionality," written by Claude. The apps produced this way are Claude-powered artifacts, meaning artifacts that call Claude through an API.